**Locating Clear attestation in a control's details**

**Clear attestation** sits in the actions menu at the end of the attestation's line, inside the control's details on claude.ai's Security posture page. A member who can attest on the page can use it. Certain attestations have a button with a trash icon where the menu would be; one example is an attestation that has ended on an automatic control or an information-only control. Clearing permanently deletes the attestation's comment.